A developer reviewing plugins for his team keeps an inventory of what each one exposes to Claude. For the document conversion plugin a colleague proposed, he needs the exact tool names and their count.

Unstructured Transform, listed in the Claude marketplace on claude.com, provides six tools:

- `check_job_status`
- `get_job_results`
- `request_file_upload_url`
- `start_extraction_job`
- `start_transform_job`
- `suggest_extraction_schema_for_file`

Four of the names contain the word "job," which matches how the plugin operates: work is submitted as an asynchronous job and results arrive through a short-lived download link. The remaining two names refer to a file upload URL and to suggesting an extraction schema, and the listing states that the plugin can draft a schema for extracting structured JSON. Further documentation is at docs.unstructured.io/transform.